Before escalating every failed setup run to a human, an on-call bot for a car-rental platform should know which failures the team can clear itself. The run registers a Google Cloud Storage bucket so that Claude's safety data lands in the company's own account.

That request belongs to customer-owned storage in Enterprise Frontier Safeguards (beta), and it creates an External Storage, Anthropic's record of the bucket. When the Admin API rejects it, read `error.details.error_code`. Two values have a fix on the developer's side:

- `unsupported_region`: send `us-east5` as the region, or choose another from **Connect storage** in the Claude Console.
- `storage_already_registered`: your organization registered this bucket earlier. Call `GET /v1/organizations/external_storage`, find the bucket's External Storage, and continue with that record's `id`.